# Case study: should a Claude Fable 5.1 workload move to Claude Fable 5.2?

Suppose one team uses Claude Fable 5.1 for three jobs: fixing code, writing research reports, and hunting for defects. Anthropic's measurements point in different directions for each, so a single verdict isn't available.

**Coding.** No upgrade within a model family solved fewer tasks on Anthropic's coding benchmarks, and most cost less per solved task. This upgrade is one of two exceptions on SWE-bench Pro problems, the other being Claude Opus 5 against Claude Opus 4.8. Over 463 problems, Fable 5.2 at `high` effort solved 96.3% for $1.39 USD per solved task, against 92.4% for $1.17 USD from Fable 5.1 at its default.

**Research.** On DeepResearch Bench II, Fable 5.2 was cheaper per task than Fable 5.1 at each effort level and scored lower. Raising effort, the parameter that governs thinking, tool calling, and self-verification, bought little: `high` ($4.82 USD per task) beat `low` ($1.49 USD) by 3.3 points for 3.2 times the cost, and `medium` was not measurably above `low`. That flat curve isn't universal, since Claude Opus 5.5 lost 13.3 points going from `medium` to `low` on DRACO.

**Defect search.** On Anthropic's internal benchmark, Fable 5.2 at `low` cost 37% less than at `high` and gave up 4.3 points. Claude Opus 5.5 at `low` fell 34 points below `medium`, for about a fifth of the cost.

**What the team does next.** It checks data retention requirements first, because Claude Fable 5.2 has them. It then works through the migration guide, since changing only the model ID can cause errors, and audits its prompts against the new model. It sweeps effort, as defaults and thinking per level can differ between models. Finally, it compares score and cost per completed task with Fable 5.1, job by job.